**Silence from storage webhooks that the bucket status can expose**

An endpoint for Claude API organization webhooks (beta) may get no events of any kind while the default workspace's encryption key is failing, provided that key encrypts the endpoint's signing secret, name, or description. Separately, a same-day start of bucket failures across several organizations, including yours, may cost you the notification emails plus `external_storage.failed` and `external_storage.recovered`. The customer-owned storage bucket's daily check result still helps: it remains current in the key case and usually reads `false` in the multi-organization case. That field is `status.healthy`.